# By hand or with Claude Code: two routes to adding user profiles

Adding user profiles to a Claude API integration means creating one record per end customer with `POST /v1/user_profiles`, keeping the opaque `uprof_` ID that comes back, and sending that ID on each request for that customer. The work belongs in the code that serves your end customers, and it doesn't require handing Anthropic any identifying information about them. You can write that code yourself or have Claude Code draft it.

## Common to both routes

Settle the organization first. Profiles are created in the one that serves end customers; ask your account team (or Anthropic support, lacking one) whether your own usage needs an organization of its own. On a cloud platform, the platform decides which organization holds the profiles and how IDs are sent.

Then gather credentials from that organization. Creating and managing profiles takes an access token with the `workspace:developer` scope, obtained for example through Workload Identity Federation, plus the developer role or higher. An Admin API key isn't needed. Sending IDs takes any credential able to call the Messages API.

## Writing it yourself

You add the create call, store the ID, send it on requests, and check that those requests carry it.

## Using Claude Code

The Claude API skill bundled with Claude Code has a `user-profiles` subcommand. Run `claude update`, open Claude Code in the repository that builds your requests, and enter:

```text
/claude-api user-profiles
```

It proposes a plan and edits code once you approve, and it asks permission before sending API requests to test the changes. An engineer should still review the result. The new code sends no IDs until you enable the setting named in the subcommand's final report.